**Q: Finance wants to know what drives the bill if we hedge Claude API requests. Does the deadline I pick matter?**

It matters, because it decides how many tasks get hedged. A hedged request is a second attempt started at a deadline, and you keep whichever attempt finishes first. Tasks that finish before the deadline add nothing. Each task that reaches it pays for a second attempt, and pays less if you cancel the slower of the two.

The extra cost therefore grows with the share of tasks that reach the deadline. An earlier deadline catches more tasks and costs more than a later one. Count how many of your recorded tasks would have crossed it, and hedge only operations that are safe to run twice.